**Am I right that the Claude Enterprise Analytics API session change could move our numbers up as well as down, and not only the session totals?**

Yes, on both points. Anthropic said that with the session-counting change announced Nov 20, 2026, session and message counts in the Claude Enterprise Analytics API can rise or fall. The chat count in user activity can rise, and other counts can change too. The new rule counts a chat in Chat and Cowork unified as a session on each UTC day that Claude successfully runs a Bash command or creates or edits a file in it, and it is rolling out gradually. Anthropic pointed readers to the release note for each field that changes.